"I changed the instruction and nothing happened," Amara told a teammate. She is a technical writer who began a Claude Code conversation with a rule about TypeScript, then came back to it with a different rule:

```bash
claude --append-system-prompt "Always use TypeScript"
claude --continue --append-system-prompt "Always reply in French"
```

This is Claude Code's default behavior. The system prompt, meaning the standing instructions sent to Claude, was recorded on the first request, and `--continue` or `--resume` goes on using that recording. Different flag text supplied on the later launch takes effect at one of two moments: once the conversation is compacted, or when she starts a new conversation.

The simplest route to her French rule is a fresh `claude` launch with the new flag and without `--continue`. To stay in the old conversation, she can add `--system-prompt-snapshot off` (v2.1.257 or later), which rebuilds the prompt on every request.